**"Rivet Common Issues" in the Zoom plugin**

"Rivet Common Issues" is a troubleshooting guide inside the `rivet-sdk` skill of the partner-built Zoom plugin, a Claude plugin for planning, building and debugging Zoom integrations that lives in Anthropic's knowledge-work-plugins GitHub repository. The guide pairs symptoms with checks for five problems: webhooks that never reach handlers, OAuth install or callback failures, multi-module runtime conflicts, API-only mode confusion, and sample parity mismatches. Its file path is `partner-built/zoom-plugin/skills/rivet-sdk/troubleshooting/common-issues.md`.